To see how a SaaS bill can grow, Claude asks three things of the contract. Is the yearly increase a fixed percentage, tied to CPI, or uncapped? Is usage beyond the plan priced on a published rate card, at a premium rate, or left unspecified? Does "fees" mean only the subscription, or does it take in "additional services" defined broadly? Each answer is compared with the team's playbook. These questions form the price escalation check of the saas-msa-review skill in Anthropic's commercial-legal plugin, found in the claude-for-legal repository.